**Plan mode and MCP skill prompts**

Plan mode in Claude Code treats MCP skills, the skills that MCP servers provide (v2.1.331 or later), in its own way when neither an ask rule nor the **Restrict to Always ask** option is set. You see the approval prompt even for versions you already accepted with **Allow this version**. The exception is a terminal session with bypass available, where the skill can load without a prompt. With an ask rule or that option in place, plan mode needs your approval each time Claude loads a skill.